Can a recurring agent go uncapped for a while and then be capped again? With a Claude Managed Agents (beta) scheduled deployment it can, unlike with an individual session, where a removed budget cannot be set again. Removal means passing the language's empty value: `None` in Python, `null` in TypeScript, C# and the CLI, `nil` in Ruby, `Optional.empty()` in Java. On the wire this is `"budget": null`.

```python
client.beta.deployments.update(deployment.id, budget=None)

client.beta.deployments.update(
    deployment.id,
    budget={
        "type": "limit",
        "max_list_cost": {"amount": "2000", "currency": "USD"},  # cents
    },
)
```